Text should appear word by word in an interactive fiction game, so its developer wrote a parser for server-sent events (SSE). She now plans to serve Claude from Amazon Bedrock and wants to know whether that parser will match what Bedrock streams back.

The answer depends on which of Bedrock's two endpoints for Claude she uses. The `bedrock-runtime` endpoint provides the `InvokeModel` and `Converse` APIs, and it streams with AWS event-stream encoding rather than SSE. The `bedrock-mantle` endpoint, which goes by the name Claude in Amazon Bedrock, provides the Messages API at `/anthropic/v1/messages` and streams with SSE.

Her parser's format therefore matches `bedrock-mantle`, provided the model she wants is available on that endpoint. If the game calls `InvokeModel` or `Converse` on `bedrock-runtime` instead, the code has to handle AWS event-stream encoding.